A contractor joins a team that ships a Claude-based bus-timetable Q&A tool and is asked to automate its quality check. She sketches a new package with plugins and config layers, then opens the repository and finds a `scripts/` directory full of Click command-line tools that everyone already uses.

An eval runner for a Claude app has no required form. It can be a script, a test file or whatever suits the repo, kept simple and written in the codebase's idiom. In this repository the fit is one more Click CLI in `scripts/`. Had everything been pytest, the runner would be a pytest test. In either form it loads the inputs, runs the app on each, grades each output, writes per-case results to disk, and prints the headline score with a confidence interval.